One Claude.ai conversation could count toward several AI fluency behaviors at once in Anthropic's February 2026 research. A user who refined a request and also questioned Claude's reasoning, for example, could register on both of those behavioral indicators. This followed from the method: every one of the 11 indicators had its own binary classifier, which gave a present-or-absent result. Anthropic used this design for the AI Fluency Index.